**Q: How does `k12-lesson-differentiation` work out which academic standard a lesson targets, and what does it keep from the result?**

In every subject, the `k12-lesson-differentiation` skill (anthropics/k12-teacher-skills) resolves the standard with `find_standard_statement`, a Learning Commons Knowledge Graph tool, provided the Knowledge Graph connector is available. It passes `academicSubject` and `jurisdiction`, meaning the U.S. state, whenever they are known. The search runs by code if the teacher or the source lesson supplies one, and by keywords otherwise.

Three things are extracted from the chosen standard: the statement text, copied verbatim; its `code`; and its `caseIdentifierUUID`. That last identifier gets stored because the subsequent calls require it. In math, for example, the progression, misconception and learning-component lookups all take it as input.